Which ID goes where? The maintainer of a bike-shop repair-quote assistant on Azure Kubernetes Service (AKS) saved only one identifier from a new Azure identity and pasted it into both Kubernetes and the Claude Console. Workload Identity Federation (WIF) on AKS uses two separate values from the user-assigned managed identity. The Client ID belongs in the Kubernetes service account annotation, and the webhook passes it to the pod as `AZURE_CLIENT_ID`. The Object (principal) ID shows up in the Microsoft Entra token as the `oid` claim, which the Anthropic federation rule matches.

```bash
az identity create \
  --resource-group <RESOURCE_GROUP> \
  --name claude-inference-identity \
  --location <LOCATION>

IDENTITY_CLIENT_ID=$(az identity show \
  --resource-group <RESOURCE_GROUP> \
  --name claude-inference-identity \
  --query clientId -o tsv)

IDENTITY_OBJECT_ID=$(az identity show \
  --resource-group <RESOURCE_GROUP> \
  --name claude-inference-identity \
  --query principalId -o tsv)
```